The Bubble AI Agent is a Claude-powered assistant that helps users refine and extend their apps from within the editor of Bubble, a no-code app development platform. The team built it after finding that generating a complete app in one pass wasn't enough. Users needed to iterate on what the app generator produced in order to move past prototypes into real products.